Match recaps for an amateur bowling league stopped at the sign-in step, and the developer has been changing Okta settings at random to see what helps. The only clue so far is HTTP `401`, error type `authentication_error`, message `Authentication failed`.

Guessing is unnecessary. When a Workload Identity Federation (WIF) exchange of an Okta token for a Claude API token is denied, the response is opaque, but the Claude Console shows the deny reason on its authentication history page: `https://platform.claude.com/keys/workload-identity?tab=history`. The developer should open that page and read the reason. With Okta, the first setting to inspect is `issuer_url` on the federation issuer, the Anthropic record of which identity provider is trusted. A mismatch there is the most common Okta-side cause. The URL must include `/oauth2/<auth-server-id>`, and the Okta org authorization server is not usable.